**Q: Someone on our team asked for Verified status in the Claude directory. Is there a record of that in the Compliance API?**

Yes. `GET /v1/compliance/activities` records a `claude_directory_case_created` activity when a member of the organization opens a case in the Claude directory, such as a request for Verified status or an appeal of a directory decision. The `case_id` field identifies the case that was opened, and `case_type` says what it asks for: `appeal`, `oauth_app_review`, `unspecified`, `upload_hosts_request` or `verified_request`. An abridged record:

```json
{
  "type": "claude_directory_case_created",
  "case_id": "dcas_01HX...",
  "case_type": "verified_request"
}
```